# Questions and answers: the files and prohibitions behind outreach-composer

**What is outreach-composer?**
It is a skill in Anthropic's small-business plugin that writes prospect outreach meant to sound as though the business owner wrote it.

**Which reference files does it list?**
There are five:

- `shared/voice-profile.md` holds the owner's voice and is shared by every skill that writes in their name.
- `reference/sequence_patterns.md` gives structure and cadence by scenario.
- `reference/slop_test.md` is the checklist that catches machine-written copy.
- `reference/output_template.md` sets how sequences are presented for approval.
- `reference/gotchas.md` lists the failure modes that get owners to stop using the skill.

**Does the voice profile change over time?**
Yes. The skill treats the first pass of a sequence as a proposal and tells Claude to ask the owner what to change. Every edit is then folded back into the profile, on the principle that a correction made once should not have to be made again.

**What does the skill forbid?**
Its "what not to do" list has six items. Claude is told not to write before learning the voice, and not to open by flattering the prospect's business, which the skill considers the single clearest tell. A follow-up may not consist only of "checking in." Merging a company name into a template may not be called personalized. Nothing may be sent without explicit approval for that batch. Results that the owner has not actually produced may not be claimed.

**Why is that last item on the list?**
The skill states that invented case studies in outreach are "a serious problem, not an exaggeration."